A secondhand bicycle marketplace runs three features on Claude Platform: notes from dealer calls, a search box that understands "light commuter bike for hills", and a screen on each checkout. The engineer believes only the checkout screen is locked down enough to escape being treated as an open assistant.

All three match typical non-promptable offerings, which reliably limit the instructions to Claude, the output, or both:

* **Meeting recap:** limits the instructions. Only the builder writes them, and people get a summary.
* **Shopping assistant:** limits the output. People ask in their own words and get only the builder's listings.
* **Fraud check:** limits both. People make a purchase and see "approved" or "declined."

One limit is sufficient, provided the product enforces it with guardrails; a system prompt alone doesn't qualify. Each feature is classified separately, and adding a chat box to any of them calls for classifying it again beforehand.